**Image clarity in Claude vision**

Claude vision is the image understanding capability available on every Claude model, including Claude Opus 5.6 (`claude-opus-5-6`). It gives the best results when an image is clear rather than blurry or pixelated. Text that matters to the task should be legible and not too small. Enlarging that text has a limit, though: a developer should avoid cropping away key visual context solely to make the words bigger. For a labeled chart, that means keeping the chart in the frame along with its readable labels.